**Q: We're a small team and I end up doing all the housekeeping: who can see what, where files live, who owns them. Am I right that Claude can help with that side of Zoom Canvas too, and not only with writing?**

Yes. The Zoom Canvas listing on the Claude marketplace says that Claude, when connected to Zoom Canvas, can do five things beyond drafting and editing. It can manage data tables, organize files and pages, add collaborators, adjust sharing permissions, and transfer ownership. Your three chores map onto that list: sharing permissions and collaborators cover who has access, organizing files and pages covers arrangement, and transferring ownership covers who owns the work. These capabilities are the listing's own claims about the connection.